**Q: I was going to check the model's tool input against its schema inside my anthropic-sdk-typescript helper, then figured that's the API's job. Am I right to skip it?**

You are. The CLAUDE.md in anthropics/anthropic-sdk-typescript lists "Validating what the API validates" as a common mistake, and it says specifically not to re-validate the tool input the model sent against its schema.

Client-side checks still have a place for things the API never sees. The guide's example is a path outside the working directory: the API has no view of that, so a client-side check covers it. In the same note, the guide describes `AgentToolContext.maxFileBytes` as a configurable cap.